`phone:read:list_sms_sessions` is the Zoom Phone granular OAuth scope behind two SMS endpoints, "Get user's SMS sessions" and "Get account's SMS sessions". In the Zoom plugin's `granular-scopes.md` reference (anthropics/knowledge-work-plugins), the user endpoint and the account endpoint have identical listings, with one unsuffixed form and two suffixed ones:

```
phone:read:list_sms_sessions
phone:read:list_sms_sessions:admin
phone:read:list_sms_sessions:master
```